New documents have arrived in a construction dispute whose timeline Marcus built some weeks ago. He wants an updated version, but he does not want to compare the old and new ones line by line to learn what moved.

When a prior chronology exists for a matter, the `/chronology` skill in the litigation-legal plugin (Anthropic's anthropics/claude-for-legal repository) increments the version number and presents the user with a diff summary, a short account of the differences from the earlier version.

There is also a check before finalizing. The skill tags events 🔴, 🟡 or ⚪ by significance under the matter theory, and it has Claude confirm with these words: "Here's what I built. Scan the 🔴 entries — anything I miscalled?" Marcus reads the diff summary, reviews the 🔴 entries, and points out any he would call differently.